**I pay for Claude Max and use Claude Code for my job. That makes me a commercial customer, right?**

No. Claude Max is one of Anthropic's consumer products, alongside Claude Free, Pro and Ultra, and Claude Code used from an account on any of those plans falls in the consumer group too. The commercial products include Claude for Work, meaning the Team and Enterprise plans, and the Anthropic API.

Anthropic describes data handling for the two groups separately. The explanation of a Primary Owner managing a member's account and data is about Claude for Work accounts. For Free, Pro, Max or Ultra, read the consumer privacy material at https://privacy.claude.com/en/collections/10663362-consumers.